**Claude compared the methods of one paper just fine but gave me only the abstract for another. Shouldn't the PubMed connector read everything in PubMed?**

It can't, because full text is available only for articles in PubMed Central (PMC), the free full-text archive of biomedical literature. PubMed holds over 36 million citations, while PMC has approximately 8 million full-text articles, so many papers that Claude finds have no complete text to retrieve. Your second paper is probably one of those.

When the full text isn't available, Claude can give you the metadata (title, authors, abstract) if that exists, along with a link to the full article so you can review it yourself.